A research firm already runs its own page-retrieval tool as an MCP (Model Context Protocol) server, and analysts keep reminding Claude to use it whenever they paste a link. The administrator would prefer that this happen by itself.

Claude Desktop has a setting for it: `replacesBuiltinTools`, placed on a local or remote entry in `managedMcpServers`. With it, web fetch gets every page through a tool of that server, and the server decides what it reaches. The setting was added to the configuration reference in v18.19841.1 (2026-12-01).

Two cautions apply. It must be set on one server only; setting it on more than one turns web fetch off. Versions matter too: it works from 6.28899.6 onward, but in 6.28899.2 it only turns web fetch off, so the administrator should update any devices still on that version first.